"Variance to exec slides" is a Claude Academy use case for Claude Cowork, listed as a 10-minute Finance task. Cowork reads a variance workbook, the spreadsheet that compares results with plan, and builds three board-ready executive slides from it. The first is a headline page, the second a drivers page and the third an outlook page. Cowork writes the three slides out as a .pptx file.